**Finding the code path that skipped fallback**

An application has fallback working for its main Claude API calls, yet some refusals still arrive without another model having been tried. One possible cause is that a different part of the system sent the request with no fallback attached: a subagent, a background worker, or a retry handler. Each of those paths is worth checking. The method being called matters too, because calls to the beta Messages methods are the only ones covered by the client-side fallback middleware.